A fitness tracker company is retiring its old website, and an engineer wants Claude to stop working with the `acme/web` repository from Slack.

Access comes from a Claude Tag Bundle, which gives Claude GitHub repositories wherever it is attached in Slack. Before removing anything, the engineer should check for access that a removal leaves in place, such as access through another Bundle.

With the Claude Tag API (beta, Claude Enterprise organizations only), removal means sending the repository's list without it, since an update replaces each list that is sent. If the write access list holds `acme-labs/*`, `acme/api` and `acme/web`, this Python SDK call drops the last entry:

```python
client = anthropic.Anthropic()

result = client.beta.organization.claude_tag.bundles.repositories.update(
    "capp_011CZkZjLP1cWxj5EtMmdgbq",
    repositories=["acme-labs/*", "acme/api"],
)
```

To remove every entry from a list, send an empty list.